A `tool_result` follows Claude's earlier response in `messages`, and that response goes back whole, thinking blocks included. This applies on the Claude Messages API when using progress updates, the notes between tool calls shown by the beta `thinking.display: "updates"` setting. In this Python example for `claude-opus-5-5`, the response happened to hold only a tool call.

```python
tool_use_id = "toolu_01D7FLrfh4GYq7yT1ULFeyMV"

messages = [
    {"role": "user", "content": "Logins fail after an hour. Find out why."},
    # Send it back whole, with any thinking blocks.
    {"role": "assistant", "content": [
        {"type": "tool_use", "id": tool_use_id,
         "name": "read_file", "input": {"path": "auth.py"}},
    ]},
    {"role": "user", "content": [
        {"type": "tool_result", "tool_use_id": tool_use_id,
         "content": "from session import retry  # tokens last 3600s"},
    ]},
]
```